**No screenshot or confirmation message after a tab operation**

It can be tempting to answer a closed tab with a line such as "done", or a newly opened tab with a picture of the viewport. In Claude's browser use tool (`browser_toolset_20260801` on the Claude API), neither belongs in the result. When opening, listing, switching or closing tabs works, the executor (the code in your application that carries out Claude's browser calls) replies with a single block describing the tabs and leaves out text and images. That block is of type `browser_state`, and the rule covers successful calls to `new_tab`, `list_tabs`, `switch_tab` and `close_tab`.